Walking out of a pitch meeting, business development lead Owen wants to move the opportunity forward in his records, add the procurement manager he just met, and reread the proposal he sent last month. His agency tracks sales in Productive, an agency management platform. The Productive connector for Claude includes a sales CRM area, CRM meaning the customer relationship records a sales team keeps. Through it Claude can access and update the deals pipeline, companies, contacts and proposals. Owen can ask Claude in chat to update the deal, update the client company's contacts, and pull up the proposal, without opening the Productive app in another tab.